A consultant building a setup tool for a furniture retailer tries to send a new team area's retained data to the retailer's own storage. The call fails with HTTP 400, and he starts rechecking the storage ID for typos.

The value of `error.details.error_code` points elsewhere: `external_storage_not_available`. The Claude API's beta Create Workspace endpoint (`POST /v1/organizations/workspaces`) returns this code when External Storage isn't available for the Workspace. In that case only `internal` storage is accepted, where `internal` means no External Storage is used.

The error's `message` says why External Storage isn't available, so he should read it first. To get the storage setting accepted, he sets it to `internal`. The storage settings are part of `inference_data_privacy`, which requires `efs-2026-10-01` in the `anthropic-beta` header.